Matillion, a data integration platform, uses Claude for several jobs beyond building pipelines from natural language. Anthropic's case study lists automatic translation of legacy codebases, which migrates existing ETL (extract, transform, load) processes without manual recreation. It also lists autonomous data operations, ranging from sampling data to optimizing transformations at machine speed, and the maintenance and optimization of existing pipelines, which improves performance continuously and adapts to changing requirements.